A skeptical security reviewer for a game server has seen tools that guess at reachability and inflate their totals. He asks how a broad sweep of a protocol can avoid becoming a list of hunches.

The Early Reachability Audit, stage 2 of the Claude Security plugin's attack-surface-analysis skill, pairs breadth with proof. It tells Claude to compare every message type against every state across every configuration, but every claim still needs a recorded trace. Each item in the inventory must have a trace from a named entry point. An item without one is unproven: it is excluded from all counts and listed separately. Findings keep their records under `findings/`, and every other item's trace goes in `inventory.md`, so the reviewer can check each claim against its trace and know the totals include only proven paths.